**Am I right that Claude Tag used to be limited to whatever tools the admin hooked up to the Slack channel?**

That's correct. Until Anthropic announced personal connectors on September 24, 2026, Claude Tag could only use the connectors an admin had attached to a channel. Those lists tended to be small by design. According to Anthropic, most organizations keep the list short on purpose, because "they want access to follow the person, not the channel." A document that only one member could open was therefore out of Claude's reach in the channel. Personal connectors changed this by letting Claude use a member's own connectors for that member's requests.